Drug Background is the form of Background subsection C that the clinical-trial-protocol skill in Anthropic's healthcare plugin uses for drug or biologic protocols only. Its five parts are drug description, mechanism of action, pharmacology, nonclinical studies and prior clinical experience. The description gives chemical, generic and trade names, class, structure and formulation. Mechanism of action covers the biological target, whether the drug is an agonist, antagonist or inhibitor, its downstream effects, and the link to disease pathophysiology.